To keep a bug-reply bot narrow, a developer at a weather-data API company built a small proxy that hides most of GitHub's tools. The bot only reads issues and comments on them, and the proxy is one more service to run.

Claude Managed Agents (beta, header `managed-agents-2026-04-01`) does this filtering in the agent definition. On the `mcp_toolset` for the Model Context Protocol (MCP) server, turn everything off through `default_config`, then enable chosen tools in `configs`:

```json
{
  "type": "mcp_toolset",
  "mcp_server_name": "github",
  "default_config": { "enabled": false },
  "configs": [
    { "name": "get_issue", "enabled": true },
    { "name": "list_issues", "enabled": true },
    { "name": "add_issue_comment", "enabled": true }
  ]
}
```

This allowlist suits an agent that needs a few tools from a server exposing many. It also keeps tools that the server operator adds switched off until the developer reviews them.